Parents ask a school district's Java chatbot when the bus will arrive. The lookup function needs a route code, and the developer wants to tell Claude both what the function does and what a route code looks like. So far he has pasted those notes into the prompt.

With the beta tool runner in the Java SDK, which runs tools for Claude automatically, those notes belong on the tool's input class as annotations. `@JsonClassDescription` on the class becomes the description of the tool, and `@JsonPropertyDescription` on each public field becomes the description of that parameter. Both are imported from `com.fasterxml.jackson.annotation`.

```java
@JsonClassDescription("Get the next arrival time for a school bus route")
static class GetBusArrival {
    @JsonPropertyDescription("Route code, e.g. R12")
    public String route;
}
```

He then pairs `GetBusArrival.class` with a function in a `BetaRunnableTool`, and the SDK builds the schema from the annotated class.